An engineering lead named Tomoko has just wired automated bug finding into her team's repository. She wonders whether to let it deliver fixes from the first day or watch it for a while.

For `pr-review-crew`, the quickstart in anthropics/claude-quickstarts where a crew of Claude agents reviews pull requests, the README's advice for CI is to start in observe mode and read every comment before turning on the crew's fixes. The comment from the quickstart's demo shows how that mode describes itself:

```text
Observe mode: this is what the crew would ask for, and it asked no one.
```

Each comment carries a risk rating and a fix for each proven bug, which gives Tomoko something concrete to judge during that period. She should also read `ci/README.md`, which says what her repository must set. The crew never merges and never pushes to the author's branch.